**Code review: requiring a single tool call from Claude Opus 5**

The goal of this Python SDK change is for each Claude API response to contain exactly one tool call. The submitted version, where `tools` holds a `get_weather` definition and `messages` asks about two cities, reads:

```python
response = client.messages.create(
    model="claude-opus-5",
    max_tokens=1024,
    tools=tools,
    tool_choice={"type": "any"},
    messages=messages,
)
```

**Finding: parallel calls are still enabled.** Claude may call multiple tools in one response unless told otherwise, because parallel tool use is on by default. Nothing in this request turns it off. The fix is the `disable_parallel_tool_use` flag.

**Placement.** Please don't add the flag next to `model` and `max_tokens`. The Claude API has no top-level parameter of that name; it belongs within the `tool_choice` object:

```python
response = client.messages.create(
    model="claude-opus-5",
    max_tokens=1024,
    tools=tools,
    tool_choice={"type": "any", "disable_parallel_tool_use": True},
    messages=messages,
)
```

**Type.** Keeping `any` is correct. What the flag does depends on the type, and with `any` or `tool` the outcome is exactly one call.

**Model.** Claude Opus 5 supports forced tool use, so this request is valid as written. If the model ID is changed later to one without forced tool use, both `any` and `tool` produce a 400 error. The replacement on such a model is `{"type": "auto", "disable_parallel_tool_use": True}`, which permits at most one call.

**Ports.** Anyone translating this to Go or C# should write `DisableParallelToolUse`. The PHP and Java SDKs name it `disableParallelToolUse`.